**Q: Our service still runs a 0.x release of the Python SDK for Claude. I assumed Managed Agents dynamic workflows would be typed there as long as I'm on the last 0.x. True?**

That assumption is wrong. Typed support for dynamic workflows in Claude Managed Agents (beta) needs Python SDK 1.13.0 or later. Every older release is missing it, which covers all of 0.x and also 1.x versions below 1.13.0.

Upgrading gets you `BetaManagedAgentsMultiagent20261001Params` for the `multiagent_20261001` block, plus types for each `workflow_run.*` event. If the upgrade can't happen now, build the request with cURL or `ant` and leave a note to upgrade later. Casting the block or silencing the type checker on the old release is the approach to avoid.